A "toil tax" on every experiment is what labs and R&D organizations pay when they have not shortened the distance between a scientist's question and a defensible result, and the gap between them and the leaders compounds. On this argument, closing that distance is what puts an organization ahead, rather than having the most compute or the biggest bioinformatics team. The claim and the phrase belong to Anthropic, in its Claude Science product guide.